**How sign-in problems surface in the MCP Inspector CLI**

A 401 or 403 from an MCP server, a consent that someone declines, and an OAuth callback that never arrives in time all end an MCP Inspector CLI run the same way, with exit code `3`. The envelope on stderr tells them apart: the HTTP rejection or an SDK authorization error is `auth_required`, an authorization server error like declined consent or `invalid_grant` is `oauth_error`, and the missed deadline is `oauth_timeout`. Declining a step-up yields `step_up_declined`, while re-authorizing without gaining the required scopes yields `insufficient_scope`.